**Regulation-to-policy gap analysis in the privacy-legal plugin**

Privacy law keeps moving. A state passes a new privacy law, the ICO (the UK Information Commissioner's Office) issues fresh guidance, or the CPPA (California Privacy Protection Agency) finalizes regulations, and an in-house team has to work out what, if anything, it must change. The reg-gap-analysis skill, part of the privacy-legal plugin in Anthropic's claude-for-legal GitHub repository, is written for that moment. It diffs the new or changed regulation against the team's current privacy policy and practice, and it produces a gap list along with a remediation plan that names owners and dates.

A diff needs a baseline. The skill tells Claude to read it from `~/.claude/plugins/config/claude-for-legal/privacy-legal/CLAUDE.md`, which holds three relevant things: the company's public promises under `## Privacy policy commitments`, the laws that already apply under `## Regulatory footprint`, and the systems list under `## DSAR process` (DSAR means data subject access request), which reflects what the company actually does operationally. Practices documented in PIAs (privacy impact assessments) also feed the comparison.

Five steps follow:

1. Scope the regulation.
2. Extract its requirements.
3. Diff them against the current state.
4. Prioritize the gaps.
5. Write the remediation plan.

The baseline matters from the first step. In the skill's words, many "new" state privacy laws are 90% CCPA (California Consumer Privacy Act) with tweaks, so scoping looks for the delta from what the company already complies with instead of working through the full text. When the steps are done, Claude is instructed to save a dated document, and a "no gaps" finding is documented like any other. As with everything the plugin produces, the result is a draft for attorney review and not a legal conclusion.